A graduate student has a batch of new binder designs and a shared GPU that is booked for the week. She wants to know whether she can still check how well the proteins might behave as products. The Binder Gauntlet skill (`binder-gauntlet` in Anthropic's anthropics/life-sciences GitHub repository, for designing and checking de novo miniprotein binders) includes a developability checks reference built on open tools only. Its checks run on CPU in seconds per design. The software needed is python, biopython, freesasa (or biotite/prody in its place) for solvent exposure, and DSSP for secondary structure. Each design needs two inputs: the sequence, and a model of the binder–target complex, which may be either the designed model or a re-predicted one. With those in hand, she can run these checks without waiting for the GPU.